Changing an organization's OpenTelemetry export target from a shell takes two variables, `DESTINATION_ID` holding the `tdst_...` ID and `ANTHROPIC_API_KEY` holding the key, plus a JSON body with one or more fields to modify. The command below stops deliveries by setting `state`; spans produced while the destination is disabled aren't delivered later.

```bash
curl https://api.anthropic.com/v1/organizations/telemetry_destinations/$DESTINATION_ID \
    -H 'Content-Type: application/json' \
    -H 'anthropic-version: 2026-10-21' \
    -H "Authorization: Bearer $ANTHROPIC_API_KEY" \
    -d '{"state": {"type": "disabled"}}'
```

This is a POST to the Claude API's Update a Telemetry Destination endpoint.